**I'm the one who gets the P1 pages from Claude Tag in our escalations channel. Can I cut it down to just the times I actually have to decide something?**

You can. Claude Tag mentions people only when its instructions say to, so adjusting those instructions changes when you hear from it. As the person receiving the P1 pages, reply under any of Claude's posts in the channel and ask to be mentioned only when a decision is needed. In Claude Academy's escalation-triage example, Zoe receives the P1 pages and makes this request by replying under one of Claude's posts.